**Searching for the cause of `credential_host_restricted`**

For a credential request in the Claude Tag API (beta, Claude Enterprise organizations only), `credential_host_restricted` (`400`) traces to a domain entry, called a "network rule" in the message. List your Bundles and read the domain entries of each, because the entry may be in a Bundle attached elsewhere. Look for a block entry matching the host, even one limited to certain methods or paths; entries that require approval show up as block entries as well. The API omits Bundles that Claude Tag manages, so check claude.ai next, and ask your Anthropic account team if nothing turns up there.